Asked to fix one broken chart in a finance dashboard, a coding agent on Claude Opus 4.6 read much of the repository, chased three theories and took a long time to reply.

Claude Opus 4.6 explores more up front than previous models, especially at higher `effort` settings. That groundwork often improves the final result, but it can also bring unprompted context gathering, several research threads, inflated thinking tokens and slower responses. When that cost is unwelcome, lower `effort` or constrain the reasoning with an instruction:

```text
When you're deciding how to approach a problem, choose an approach and commit to it.
Avoid revisiting decisions unless you encounter new information that directly
contradicts your reasoning. If you're weighing two approaches, pick one and see it
through. You can always course-correct later if the chosen approach fails.
```